A help-desk product logs token counts in its own table to work out how much Claude usage each client company generates. The team wants Claude Platform to attribute requests to clients, both when the client pays and when the product absorbs the cost.

With Linked billing (Claude Platform OAuth, beta), each customer has a user profile. Send every request for that customer as your operator service account, your back end's own identity, with the profile ID in the `anthropic-user-profile-id` header. The request then counts toward that profile's usage no matter who pays. The Python SDK sets the header from `user_profile_id`:

```python
message = client.messages.create(
    model="claude-opus-5-6",
    max_tokens=1024,
    messages=[{"role": "user", "content": "Hello, Claude"}],
    user_profile_id="uprof_01HV9Z",
)
```

This request omits `billing_policy`, so you pay. An organization that Anthropic has limited to billing customers has such requests refused.